Switching a Claude 4.5 or later model from dynamic routing to geographically fixed routing on Amazon Bedrock (`bedrock-runtime`) raises its price by 10 percent, provided the workload runs outside AWS GovCloud. The cheaper side of that comparison is the global endpoint, selected with the `global.` model ID prefix, which has no premium attached. The costlier side is a regional endpoint, known as CRIS and selected with a geographic prefix such as `us.` or `jp.`.